**We added a second Kubernetes cluster for our Claude Enterprise MCP tunnel, and its logs show `HTTP 403 Forbidden`. The first cluster is fine. Who fixes this, and how?**

Check whether your organization has a Claude IP allowlist. If it does, the new cluster's egress address, meaning the address its outbound traffic comes from, may not be on it. A missing address makes the tunnel client log `HTTP 403 Forbidden`, and the same gap makes tunnel setup fail with 403.

The fix belongs to an Owner, which means someone with the Owner or Primary Owner role. That person adds the egress address of each cluster, host, or forward proxy that the tunnel stack uses. Having the first cluster on the list doesn't help a second one that leaves from a different address.